To check whether accounts match an estate plan, an advisor needs to know what this particular plan intends, not what similar plans typically provide. Claude is therefore told to rely on what the estate platform, such as Wealth.com, actually reports: each trust's name and type (a revocable living trust or an ILIT, for instance), the assets it should hold, who inherits what, the key documents, document-internal problems and the balance sheet. That retrieval is Step 2, "The Estate Plan — What It Intends," in the `estate-and-tax-brief` skill of Anthropic's Claude for Financial Advisors plugin.